**Why an issuer's polling state may be null**

A null polling state on a federation issuer typically has one of three explanations. The issuer may use inline keys and so not be polled, the status may be temporarily unavailable, or polling may not have begun. Otherwise, the live state of Anthropic's JWKS (JSON Web Key Set) polling is filled in on list responses and single-issuer retrieval alike, archived issuers included. The Anthropic Terraform provider exposes it as `poll_status` in the `anthropic_federation_issuers` data source.